Two outcomes of asking Claude for a conversation summary are handled by simply moving on with the history intact. In one, the call finishes with no text. In the other it is declined, since summarization in on-demand compaction (Claude API beta, header `compact-2026-09-04`) gets no exemption from the usual safeguards. You can compact later in either situation. The textless call shows `stop_reason` `"end_turn"`, and the declined one shows `"refusal"`, with the policy category given in `stop_details`.